Create operations on Agents, Sessions and Vaults in Claude Managed Agents (beta) form one rate limit group, capped at 300 requests per minute (RPM) per organization. All other operations on those three resources form a second group, capped at 600 RPM per organization. No maximum number of concurrent requests is listed for either group.

| Operations on Agents, Sessions, Vaults | RPM |
|---|---|
| Create | 300 |
| All other | 600 |